**Telling a run thread that its tool call won't be executed**

Pending tool calls from a workflow run's threads might survive a `user.interrupt` in Claude Managed Agents (beta), so answer every one. (A workflow run executes a program the agent wrote to run other agents.) Calls awaiting confirmation are cancelled by denying them. For a custom tool call that's already allowed, return text in `content` explaining why, and set `is_error` to `true`, spelled `isError` in Java and PHP and `IsError` in C# and Go. In Python:

```python
client.beta.sessions.events.send(
    session_id,
    events=[
        {
            "type": "user.custom_tool_result",
            "custom_tool_use_id": event.id,
            "content": [{"type": "text", "text": "Not run: the operator halted the task."}],
            "is_error": True,
        },
    ],
)
```